**I'm new to the Zoom Video SDK for Web and keep seeing "Level 0" through "Level 3". When do I use which?**

The levels are layers of the SDK's object tree, as laid out in the Zoom plugin's singleton hierarchy guide. Level 0 comes before SDK init and is for checking compatibility, for example `ZoomVideo.checkSystemRequirements()`. Level 1 handles the session lifecycle and hands out clients, as in `client.join(...)` or `client.getChatClient()`. Level 2 has two parts: media operations on the Stream, such as `stream.startVideo()` and `stream.attachVideo()`, and feature-specific operations on clients, such as `chatClient.send(...)`. Level 3 is participant information, read from fields like `user.bVideoOn` and `user.displayName`.